A freelance illustrator receives a commission agreement as a PDF and wants her handwritten name on the last page without printing and scanning it. She already has a picture of her signature on her laptop.

The `/pdf-viewer:sign` command covers this job. It belongs to the PDF Viewer plugin in Anthropic's GitHub repository anthropics/knowledge-work-plugins, and it adds a visual signature or initials to a PDF by means of an image annotation, which is a picture placed on the page. Its argument hint is `[path-or-url] [signature-image-path]`, so she names the document first and the picture second:

```
/pdf-viewer:sign commission.pdf /path/to/signature.png
```

The document can be given as a path or a URL. What lands on the page is an image of her signature, not a certified or cryptographic digital signature.